A salesperson at a brokerage needs the core argument about a stock in a few clear points, each backed by a figure and a date range. In the initiating-coverage skill, from the equity-research plugin of Anthropic's anthropics/financial-services repository, that argument is the Investment Thesis. It is the first item in Step 4 of Task 5 (Report Assembly), the step where Claude writes the synthesis sections after finishing the quantitative ones in Step 3. The thesis runs 800-1,200 words and is built on 3-5 key pillars, meaning the main supporting arguments. Each pillar is 200-300 words. Claude is told to lead with a key statistic, quantify the financial impact and include a timeline. The repository stages every output for human sign-off, so a qualified professional reviews the thesis first.